**Q: How is the launch-your-agent session meant to end, and do I have to wait for the schedule to fire to know it works?**

The design notes in `cma-primitives.md` say the roughly 60-minute flow of the launch-your-agent skill can credibly end with the founder's agent live on a recurring schedule. The mechanism is a Claude Managed Agents scheduled deployment: cron, timezone and initial events, set up in one call. The notes present it as the headline moment showing that the agent is a worker, not a chat. You don't have to wait, because the notes advise testing instantly with a manual `run` before trusting the cron:

```
POST /v1/deployments/:id/run
```

This call fires the deployment immediately.